**`increase_requests.approve` and `increase_requests.deny` (Anthropic Python SDK)**

`client.organization.spend_limits.increase_requests.approve(spend_limit_increase_request_id, **params)` approves a spend limit increase request. It POSTs to /v1/organizations/spend_limit_increase_requests/{spend_limit_increase_request_id}/approve and returns `IncreaseRequestApproveResponse`. The opposite decision is `.deny(spend_limit_increase_request_id, **params)`, which POSTs to the same request's `/deny` path. The two Anthropic Python SDK methods have different return types, because `deny` returns `SpendLimitIncreaseRequest`.

```python
increase_requests = client.organization.spend_limits.increase_requests
# IncreaseRequestApproveResponse
approved = increase_requests.approve(spend_limit_increase_request_id, **params)
```